A lawyer who spent years at a private bank has joined the legal office of a public university. Her first assignment is a suspected expense fraud by a staff member, and she plans to reuse her old interview script.

Intake in the employment-legal plugin from Anthropic's claude-for-legal repository raises a question first. The plugin's internal-investigation skill has Claude ask whether the company is a public employer (government entity, public university, state or municipal agency) or is otherwise acting under color of state law. If so, the matter is flagged for Garrity research.

The skill explains why: compelled statements in public-sector investigations have special use-immunity consequences, and they change how interviews must be conducted and documented. A public university is on the list, so the flag fires for her matter. The skill says not to interview until the protocol is adjusted, so her script waits.